**`Plugins.Versions.Download` in the Anthropic Go SDK (beta)**

`client.Beta.Organization.Plugins.Versions.Download` downloads the content of one version of an organization plugin. It is a beta method of the Anthropic Go SDK and calls GET /v1/organizations/plugins/{plugin_id}/versions/{version}/content. Two details set it apart. First, it returns a raw `*http.Response` and an error instead of a typed SDK struct. Second, the string argument after the context is the version rather than the plugin ID. The last argument is `anthropic.BetaOrganizationPluginVersionDownloadParams`.

```go
// params: anthropic.BetaOrganizationPluginVersionDownloadParams
resp, err := client.Beta.Organization.Plugins.Versions.Download(ctx, version, params)
// resp is an *http.Response
```